**Our Claude assistant handles exactly one specialty, and users can't be mistaking it for a general chatbot. Why was it called promptable?**

Breadth of subject isn't what the classification turns on. An assistant that covers only one field, legal research for example, is still promptable on Claude Platform if two things hold: end customers (your own customers) can ask in their own words, and they get Claude's answers as written.

A non-promptable offering reliably limits the instructions, the output, or both, and the product itself has to enforce the limit with guardrails. A shopping assistant that returns only your catalog listings meets that bar on the output side. A system prompt that names a specialty isn't enough.